Devon has working code that sends Claude one prompt at a time for a recipe site. He wants to hand over many prompts together, and he is unsure how to package each one.

The Message Batches API fits: it processes large volumes of Messages requests asynchronously and cuts costs by 50%. Each request in a batch is an object with two keys. `custom_id` names the request, and the Claude Cookbook example (October 8, 2024) uses descriptive strings such as `"simple-question"`, `"image-analysis"`, `"system-prompt"` and `"multi-turn"`. `params` holds the Messages parameters, such as `model`, `max_tokens`, `messages` and, optionally, `system`. In the Anthropic Python SDK:

```python
import anthropic

client = anthropic.Anthropic()
batch_requests = [
    {
        "custom_id": "simple-question",
        "params": {
            "model": "claude-sonnet-5-5",
            "max_tokens": 1024,
            "messages": [{"role": "user", "content": "What is quantum computing?"}],
        },
    },
]
response = client.beta.messages.batches.create(requests=batch_requests)
```